**Reviewing a pull request that changes effort mid-chat**

A reviewer checking code that alters Claude's effort level during a conversation can ask three questions. Does `messages` gain a `role: "system"` entry with empty `content` and the target level under `output_config.effort`? Is `mid-conversation-output-config-2026-07-01` sent as a beta header (or, on the Amazon Bedrock InvokeModel API, in the body's `anthropic_beta` array)? Is the top-level effort identical to that of earlier requests? Three yes answers describe a per-message effort change, a Claude API beta for select models.